**Q: Typefully plus Claude: what control do I get over timing?**

The Typefully listing on Claude's marketplace names two ways to time a post. With Typefully connected, you can ask Claude to schedule posts at your best times, or you can ask it to publish right away. There is also a planning option: you can ask Claude to plan your week ahead on your content calendar. One condition applies to immediate publishing, since the listing states that nothing goes live immediately unless you explicitly confirm it. Typefully is a social media scheduler covering X (Twitter), LinkedIn, Substack, Threads, Bluesky, and Mastodon.